**Where a payee, address, or URL should come from**

A payee, address, or URL inside Claude's tool call may have been influenced by injected text, so a Claude API application shouldn't act on it directly for a risky step. Two designs avoid that: accept an ID and retrieve the value in code, or compare the supplied value with a list that the application keeps. An `issue_refund` tool that accepts just the refund's ID and reads the amount and payee from the application's records follows the first design, the ID lookup.